**Q: My callback gets a frame object from the Zoom Video SDK. How do I reach the pixel bytes?**

That object is a `YUVRawDataI420`, and it exposes its three planes through separate methods. `GetYBuffer()` returns the Y plane, which holds luminance (brightness). `GetUBuffer()` and `GetVBuffer()` return the U and V planes, which hold chrominance (color). All three return `char*`. For the total buffer size, call `GetBufferLen()`, which returns an `unsigned int`. The Windows raw capture guide in the partner-built Zoom plugin (anthropics/knowledge-work-plugins) lists these methods and fetches the planes this way:

```cpp
char* yBuffer = data->GetYBuffer();
char* uBuffer = data->GetUBuffer();
char* vBuffer = data->GetVBuffer();
```